**Structural work before content (pptx skill)**

Structural work, in Anthropic's pptx skill, means adding, deleting and reordering slides, and the skill says to finish all of it before editing any slide's content. Two of its scripts explain the rule. `add_slide.py` copies a slide file verbatim, so duplicating after an edit clones the edited content. `clean.py` deletes any slide missing from `<p:sldIdLst>`, the slide list in `ppt/presentation.xml`, and that includes a slide you have just written.